# Routing requests on a platform that offers Enterprise Frontier Safeguards

A platform that serves Claude to business customers and offers Enterprise Frontier Safeguards (EFS) has to pick a destination for each request. Two things about the customer settle the choice: which program applies to them, and, for an EFS customer, who holds the storage bucket.

**Is the request for the platform's own use?** Send it through the platform's internal organization and attach no user profile ID.

**Is it for an EFS customer whose bucket the platform holds?** Use the workspace with EFS on.

**Does the EFS customer hold their own bucket?** Their traffic belongs in that customer's linked workspace.

**Does the customer get zero data retention (ZDR) instead of EFS?** Route the request to the workspace for ZDR traffic.

**Does the customer have neither EFS nor ZDR?** The workspace without EFS carries those requests.

For customer traffic, the request identifies the customer with the ID of their user profile, the record that represents that customer to Anthropic. The ID travels in the `anthropic-user-profile-id` header, and it goes on every request for that customer. Before real requests for the very first EFS customer go out, the platform verifies that the setup works.

One content rule applies on top of the routing choices: protected health information must never be sent to a workspace with EFS on.